After turning on Claude's pull request reviews, a platform engineer gets two opposite questions. A developer asks whether a clean review means he can merge right away, and a manager asks whether serious findings can stop a merge. The PR review play in Anthropic's AI-native SDLC playbook covers both. Claude's findings do not approve or block a PR on their own, and branch protection still requires approval from a code owner, so the developer waits for that person whatever the review says. The tech lead sets this human threshold. As for the manager's request, a platform engineer who wants to gate merges on findings can read the severity counts that the check run publishes as a machine-readable tally, and base the gate on those counts.